A freelance data consultant registered Anthropic's example agent server on his laptop by typing out the full path to its folder. He has now fetched the current version from its new repository, but his registration still refers to the old folder, and he is unsure whether it needs redoing.

It does. The Managed Agents MCP server, an example for Claude Managed Agents, moved from anthropics/claude-cookbooks to anthropics/claude-quickstarts, and its directory name changed from `cma-mcp` to `mcp-server-typescript`. Anyone who registered the stdio server with an absolute path has to register it again from the new location, since the saved path names the old directory.

He should locate `managed-agents/mcp-server-typescript` in his copy of claude-quickstarts and register the stdio server from there. The stdio transport itself works the same way as before, and so do the nine tools.